**Our wrapper script treats exit status `3` from `axt-verify events FILE` as always harmless. Fair?**

Only at first. Status `3` appears when an event in the file is pending, meaning its index is past the latest published checkpoint of the Access Transparency transparency log (in beta). Unlike `run`, the `events FILE` command has no later run to settle the event, so it waits up to a minute for a covering checkpoint. If none is published, it reports the event as not yet covered and exits `3`. Try again later.

Your script should track repeats. When two runs at least a day apart report the same event as not yet covered, handle it as a verification failure and escalate as for exit status `1`: to your Anthropic account representative or Anthropic support.